**Q: Web Fetch in our Code sessions checks domains against api.anthropic.com. We use Claude Desktop on 3P. Can I switch that check off, and will the switch stick?**

You can, with the `skipWebFetchPreflight` key. In Claude Desktop on 3P it turns off Claude Code's Web Fetch domain check against `api.anthropic.com` for Code sessions.

Whether it sticks depends on what else you deploy. The key is one of the always-applied ones, which the app hands directly to the Claude Code process, but it carries an exception: a separately deployed Claude Code managed-settings file that sets `skipWebFetchPreflight` takes precedence over the Desktop key. If the check is still running after you set the key, look for that same name in your `managed-settings.json`.